**Worked example: one user's chats from February, oldest first**

Suppose a script must list the chats that one user created during February 2026 in one organization. The tool is the Claude API's compliance endpoint List chats, `GET /v1/compliance/apps/chats`.

**Identify the organization.** Calling `GET /v1/compliance/organizations` enumerates organization IDs. The `organization_ids[]` filter takes either form of identifier, an `org_...` ID or the organization UUID.

**Pick the listing style.** A listing for specific users passes `user_ids[]`, leaves `order_by` at its default value of `created_at`, and uses `created_at.*` filters or no time filter at all. The task is about creation dates, so this fits directly.

**Express the month.** Time filters are RFC 3339 date-times supplied through the `created_at` or `updated_at` query object. Each object accepts `gt` (after), `gte` (at or after), `lt` (before) and `lte` (at or before). February becomes at or after February 1 and before March 1:

```
GET /v1/compliance/apps/chats?organization_ids[]=<org_id>&user_ids[]=<user_id>&created_at.gte=2026-02-01T00:00:00Z&created_at.lt=2026-03-01T00:00:00Z
```

**Read the order.** The endpoint sorts by the `order_by` key in ascending time, so the chat created earliest in February is first. Two chats with an identical creation time are ordered by id.

**A variation to avoid.** Replacing the `created_at` filters with `updated_at` filters, to ask which of this user's chats changed in February, produces a deprecated request. Update-time filters alongside `user_ids[]` are rejected after 2026-09-22.